**So I allowed a few things for the session in a cloud session, went for coffee, and came back to the same permission question again. Why would it forget?**

One possible cause is a move to a new worker. Claude Code 2.1.319 changed cloud sessions to drop session-scoped allow rules, the approvals that last for that session, at a move to a new worker when their deny and ask rules can't all be kept. You may then be asked again for something you had already allowed. The drop is conditional: it happens at the move, and only when the deny and ask rules can't all be carried over.